**A Claude Code background session whose directory can't be found**

When Claude Code looks for a background session's directory and it isn't on disk, the session doesn't start. Bringing the directory back resolves the problem, and so does beginning a fresh session from a directory that is present. Claude Code reports this as one of the variants of its workspace-not-trusted error, with the wording `<path> could not be resolved on disk`.